**Permission for one human check doesn't carry over**

Owen, a logistics analyst on a Team plan, allowed Claude to attempt a verification puzzle on one carrier's site. Ten minutes later a second carrier showed its own puzzle and Claude asked again. Owen had assumed his first answer covered the whole job.

The button he selected, **Let Claude try**, is the permission that Claude Desktop offers when Claude meets a CAPTCHA or other human check in the built-in browser. Each grant applies to a single check on a single site and lasts up to three minutes, so a new check needs a new decision.

The option can also be absent, since not every site or task offers it. On Team and Enterprise plans an owner has to allow it before it is available. Without it, Owen can select **Go to the page** and complete the check himself.